A clinical operations lead wants study plans checked faster, but she refuses to let software have the final word on any finding. Anthropic's "Enterprise AI Transformation Guide for Life Sciences" lists clinical trial protocol analysis, the review of a trial's written plan, among its strong first pilot projects. In the guide's description, Claude ingests full protocols, cross-references them against guidance, flags inconsistencies, and produces structured summaries with cited protocol sections for reviewer validation. Her reviewers would receive each summary with pointers to the relevant parts of the protocol and confirm the findings themselves. The guide calls this a low-risk way to move faster because a human validates every finding.